**My Claude Code hook calls `claude -p` and dies with `Not logged in`. The parent session authenticates fine with `CLAUDE_CODE_OAUTH_TOKEN`, and I never turned on any scrubbing. What am I missing?**

The nested run never receives that token. When `claude -p` is started from inside a Claude Code hook or Bash command, `CLAUDE_CODE_OAUTH_TOKEN` isn't inherited. This holds whether or not you use `CLAUDE_CODE_SUBPROCESS_ENV_SCRUB`, the setting that removes credentials from subprocess environments, so leaving the scrub off doesn't help. Give the nested run its own credential, such as `ANTHROPIC_API_KEY`, set within that hook or command:

```bash
export ANTHROPIC_API_KEY="your-key"
claude -p "Summarize the changed files"
```